The owner of a small bakery wonders whether a quickly built site would look like every other site, and whether her prices and opening times would be easy to find. Her shop sign is green, and she would like the page to match.

WeInc's listing for Instant Website, its plugin in the Claude marketplace, describes what a new site contains. Colours and fonts are suited to the kind of business, or the user can ask for a colour, so she can tell Claude she wants green. The site includes photos of businesses like hers. Services, prices and opening hours each get their own section, and the business's name and town appear in both the heading and the page title. She supplies those details when she describes the bakery to Claude.